**Q: I've got my SDK keys and OAuth app sorted for a Zoom bot. Is there some account-level switch I also have to flip for raw audio and video?**

A: There is. The Meeting SDK Bot (Linux) guide in the Zoom plugin, which is a partner-built Claude plugin in anthropics/knowledge-work-plugins, lists the Raw Data entitlement as a prerequisite for a Meeting SDK bot. You enable it under Admin → Account Settings → Meeting → "Allow access to raw data". It appears as its own item, alongside Zoom Meeting SDK v5.15+ (Linux), the SDK Key and Secret, the OAuth app and the REST API scopes, so having credentials does not complete the list.